The brief that Claude Cowork produces in the post-earnings workflow covers three things: what moved the stock, where the user's forecast was off, and the exact cells to look at on opening the workbook. In an example for a company called ACME, the brief names gross margin of 45.7% against the model's implied 42.4% as the driver, and lists Assumptions!C7, an FY28E gross margin of 43.0%, as the one assumption to review.